**Usage and Cost Analytics API authentication on AWS and Google Cloud**

The beta Usage and Cost Analytics API offers both its `/usage` and `/cost` endpoints on two cloud platforms, and neither takes an Admin API key. On Claude Platform on AWS, requests use that platform's base URL and authentication, and AWS IAM authorizes them through the actions `ListAccountUsage` and `ListAccountCost`. On Claude Models on Google Cloud (Anthropic managed), requests go to the organization-level base URL with Google Cloud credentials; `/usage` needs the IAM permission `usageAnalytics.list` and `/cost` needs `costAnalytics.list`.